Inside Hana's cluster, services already recognize each other by certificates exchanged on both sides of the connection. As the platform engineer, she assumes the same method is a standard choice for her unattended worker that calls Model Context Protocol (MCP) servers.

That method is mTLS (mutual TLS), and the MCP proposal SEP-1046, created on 2025-07-23, did not include it in the OAuth client credentials flow. The proposal constrained the flow to two options, JWT Assertions as per RFC 7523 (RECOMMENDED) and client secrets via HTTP Basic authentication, and left out all others to maximize interoperability and minimize SDK complexity. To stay within the flow as proposed, Hana's worker uses one of those two. SEP-1046 does not reflect protocol changes made after it was finalized, so she should verify the position in the current MCP specification.